Binary files and plain text documents are returned together when a client lists a project's attachments through the Claude Compliance API with `GET /v1/compliance/apps/projects/{project_id}/attachments`. Code that handles the results needs a way to tell which object shape it is holding. A plain text document, the `ProjectDoc` object, is marked `"project_doc"`, whereas a binary file, the `ProjectFile` object, is marked `"project_file"`. The field that carries this marker is `type`.